**Changing `model` between turns**

The `model` field can differ from one Claude API request to the next without counting as an edit to the conversation. It is not included in the conversation record that a `thinking` block's `signature` holds. Moving from `claude-opus-5` to `claude-fable-5-1` with the history untouched therefore cannot fail the prefix check, the preserved-thinking test for unchanged earlier content. A separate test, the model check, still decides whether the new model reads the replayed blocks.